Learners who want to check their understanding while studying Claude on Vertex AI meet a quiz at the end of every topic section, from the opening section on API access to the last one on agents and workflows. Those eight section quizzes and a final assessment quiz add up to nine in total, and a completion badge appears at the end of the outline. This is how Claude Academy structures assessment in its course "Claude with Google Cloud's Vertex AI".